To plan a product launch, Mateo uploaded his rough notes, a draft announcement and a spreadsheet to a Claude chat, then asked Claude for an interactive timeline. He wants his colleagues on the Team plan to see the timeline, and he assumes the link carries only the finished result.

It carries more than that. On Claude Team and Enterprise plans, sharing an artifact made in a chat (a legacy artifact, shared with "Share & copy link") also gives viewers access to the attachments and files in that chat. Everyone in the organization who can open the timeline could reach his notes, the draft and the spreadsheet. Before he clicks "Share" and then "Share & copy link," Mateo should look through what he attached to the chat and check for sensitive documents.